**A tool file saved directly in `agents/` is refused**

Saving a custom tool definition straight into `agents/` makes it look like an agent file, and the CLI won't insert such a file into a tool list. Move it down a level, to `agents/tools/`:

```json
{
  "type": "custom",
  "name": "get_ci_status",
  "description": "Get the CI status of a pull request",
  "input_schema": {
    "type": "object",
    "properties": {
      "pull_request": {"type": "integer", "description": "Pull request number"}
    },
    "required": ["pull_request"]
  }
}
```

A YAML or JSON file holding a single tool or several is then spliced in wherever the Claude API agent's `tools` names it by path or glob. This insertion is done by `ant apply`, in `ant` CLI 1.30.0 and later.